**Classifying a failure that arrives after streaming has begun**

Once a Claude API stream is open, an error can come as an event within it. Status-based SDK classes, such as those for 429 and 529, can't catch that event, and classes for individual error codes can't either. The reason is the status attached to it, which is either the 200 of the stream itself or missing. Branch on the error's type. PHP reads it with `getType()`, Rust with `error_type()`, Java with `type()`, Go with `Type()` and C# with `Type`. Python, TypeScript and Ruby use plain `type`.

```php
try {
    // read the stream
} catch (APIStatusException $e) {
    $type = $e->getType();
}
```